**Drafting a design doc. Where do dreams sit on Claude Platform, how mature are they, and what's the opt-in?**

Put them under the Managed Agents API, offered on the Claude API. A dream lets Claude review an agent's memory store and past sessions and produce a new, cleaned-up store. The status to record is research preview, on select models only, and access is requested at https://claude.com/form/claude-managed-agents.

For the opt-in line, list the two required beta headers:

- `managed-agents-2026-04-01`
- `dreaming-2026-04-21`

Dream endpoints specifically need the second one, since the first alone doesn't grant access to dreams. If your design also touches memory stores directly, note that those calls use a third header, `agent-memory-2026-07-22`. The SDK handles header selection.